**What does the message look like that gives an existing Claude tool a new schema between turns?**

Under beta header `inline-tools-2026-09-15`, append a system message to `messages[]` with a `tool_addition` block that wraps the full definition. In Python:

```python
{"role": "system", "content": [
    {"type": "tool_addition", "tool": {"type": "tool_definition", "definition": {
        "name": "search_database", "description": "Search orders by customer",
        "input_schema": {"type": "object", "properties": {"customer": {"type": "string"}}}}}},
]}
```

From that point on, this definition replaces the earlier one named `search_database`, and `tools[]` stays as first sent. It works on the Claude API, Claude Platform on AWS, Claude Models on Google Cloud (Anthropic managed) and Microsoft Foundry, with supported models such as Claude Opus 5.6 (not Claude Sonnet 5). During the beta, the computer use and browser use tools can't be defined this way: declare them in `tools` and add them by reference.